**Q: Am I right that Jared Sires still saw a place for senior engineers even after he started building with Claude Code?**

Yes. Sires, a former account executive who became a go-to-market product manager at Anthropic, described a split in which he designs and engineers help finish. Quoted in Anthropic's June 5, 2026 article about his work, he said: "I feel like with the technical barrier dissolving, I'm almost able to design more products and have senior engineers help me implement to the final stretch." He added, "I'm able to augment and do more things." Note his qualifier "almost," and that senior engineers appear in his account as the people who help with implementation at the end.